`agent` is a read-only nested attribute of the `anthropic_beta_deployment` data source in the Anthropic Terraform provider (public beta). It references the agent that a Claude Managed Agents deployment runs, resolved to a concrete version. The attribute contains two read-only fields: `id`, which is a String, and `version`, which is a Number.

```hcl
output "agent_id" {
  value = data.anthropic_beta_deployment.example.agent.id
}
```